A change to where a Claude Tag bundle applies takes full effect only in new Slack threads. A thread that is already running keeps the skills, plugins, and custom instructions it started with. Connectors are handled differently: one added after a thread started still works in that thread if someone asks Claude to use the service by name. After changing a bundle's placement, test it in a new top-level thread.